`failIfUnavailable`, a Boolean in the Claude Code managed `sandbox` block, gets special treatment when its value is invalid on v2.1.283 or later. Claude Code drops the value instead of reading it as `true`, so an unreadable setting never keeps sessions from starting across the fleet. Quoted Booleans are handled leniently in the same block: a key set to the string `"true"` or `"false"` counts as that Boolean. In that case `/status` displays a notice asking you to remove the quotes, not a warning.